**Agents should roam the web except for a couple of junk sites, and not pull in book-length pages. Which knobs on self-hosted Claude Managed Agents?**

Use `web_tools.blocked_domains` (`CMA_WEB_TOOLS__BLOCKED_DOMAINS`) for the junk sites: no agent can read those domains through `web_search` or `web_fetch`. The opposite approach is `web_tools.allowed_domains` (`CMA_WEB_TOOLS__ALLOWED_DOMAINS`), the only domains that agents can read, where each entry covers its subdomains. Set one of the two, never both.

For page size, `web_tools.max_content_tokens` (`CMA_WEB_TOOLS__MAX_CONTENT_TOKENS`) caps how many tokens of one fetched page `web_fetch` hands to the model. It has no default. Setting any of these makes `web_tools.enabled` default to `true`.